**`app.sendToolListChanged()`**

`app.sendToolListChanged()` is the MCP Apps SDK method that an MCP App's view calls when the tool list returned by its `onlisttools` handler changes. It applies to views that define app tools for Claude with handlers and hand-written JSON Schema. The method requires `@modelcontextprotocol/ext-apps` 1.7.0 or later. In this TypeScript example, the handler returns an array that the view later empties:

```ts
import { App } from "@modelcontextprotocol/ext-apps";

const app = new App(
  { name: "Shopping list", version: "1.0.0" },
  { tools: { listChanged: true } }
);

let tools = [
  {
    name: "add_item",
    title: "Add item",
    description: "Add an item to the shopping list that is open in this view.",
    inputSchema: {
      type: "object",
      properties: { name: { type: "string" } },
      required: ["name"]
    }
  }
];
app.onlisttools = async () => ({ tools });
// Set app.oncalltool here to run each call.

await app.connect();

tools = [];
app.sendToolListChanged();
```